**Which number belongs on the usage dashboard?**

An internal dashboard at a news-archive company charts tokens per summary. Since long summaries now span several requests behind one SDK call, the developer isn't sure whether the reported figure covers only the last request, or whether it needs adding up.

With Resumable Messages (beta, header `resumption-2026-10-08`) and the Claude SDK's automatic resuming, `usage` is the total of the turn, so no adding up across requests is needed.

The exception is a turn served by more than one model. Then `usage` covers only the last model, while `usage.iterations` covers them all. A dashboard that reads `usage` alone would miss the earlier model's share for such turns, so the developer should read `usage.iterations` whenever a turn may have involved several models. These rules describe automatic resuming in the SDK.